**An HTTP wrapper that adds too much**

At a farm-equipment support company, every outgoing Anthropic request passes through a wrapper that attaches a profile ID header. When a developer used the same wrapper to fetch messages that Anthropic had flagged for investigation, every fetch failed. The company runs on Claude Models on Google Cloud (Anthropic managed).

The header is the cause. On Claude Models on Google Cloud (Anthropic managed) and on Claude Platform on AWS, a message read through the beta Safety Cases API fails if it carries `anthropic-user-profile-id`. The header has to be absent from every read.

The developer routes these reads around the wrapper. Sending the header wouldn't unlock messages sent with a user profile, since those can't be read through the API on these two platforms. For them, the message's Transcript file in the workspace's Case bucket is the route, if the workspace has a bucket.